**Glossary of async tool terms for the Claude Messages API**

Async tools let an application acknowledge a slow tool call at once and deliver the outcome later, while Claude keeps working. They need no beta header of their own.

**Running result.** A `tool_result` block with `"status": "running"`. Answering a call with one makes the call async.

**Late result.** Any further `tool_result` block for the same call, matched by the `tool_use_id` of that call.

**Progress update.** A late result that is itself a running result. It puts new output in `content` while the work continues, so Claude can learn of a failed test before the suite finishes:

```json
{
  "type": "tool_result",
  "tool_use_id": "toolu_01",
  "content": "Job 12: 120 of 228 tests done so far. FAILED test_login",
  "status": "running"
}
```

**Final result.** The result that ends the call. A call gets one even when a running result already delivered the last of its output. A brief `content` such as `Job 12 has finished.` does the job. A `completed` result without `content` is valid for the API, but Claude might answer it by calling `wait` for more output.

**Wait tool.** A tool, `wait`, that the application declares in `tools`. Claude calls it when it has nothing else to do or say until a result arrives, and the application answers it.

**Ended turn.** A response with `stop_reason` set to `end_turn` and no tool call of any kind, `wait` included. It can arrive while a call is running, and it leaves the application nothing to answer until a late result is ready.

**Empty response.** A response whose `content` has no blocks. The response that ends a turn during a running call can be one. The application leaves it out of `messages` and, once a result is ready, sends that result by the rules for a response that was left out.